Curators at an online stamp-auction house review their cataloguing agent's saved notes and click "discard" on outdated ones. Minutes can pass between reading and clicking, and the agent, built on Claude Managed Agents, may rewrite the note meanwhile. The developer wants the discard tied to the exact text that the curator saw.

Each note is a memory in a memory store (public beta, header `agent-memory-2026-07-22`, set by the SDK), and `memories.delete` supports a conditional delete through `expected_content_sha256`. The value is the memory's `content_sha256`, kept from the time of reading. In Python:

```python
mem = client.beta.memory_stores.memories.retrieve(memory_id, memory_store_id=store.id)

client.beta.memory_stores.memories.delete(
    mem.id,
    memory_store_id=store.id,
    expected_content_sha256=mem.content_sha256,
)
```

The parameter differs from the one on `memories.update`, which guards against concurrent writers with a `precondition` object of type `content_sha256`.